**Updated my agent to drop `speed`. Is that the whole job?**

*Claude Managed Agents question. The agent ran Claude Opus 4.8 with `speed: "fast"`, and I want to stay on that model. I sent an update and figured I was done.*

Two checks remain. First, review what you sent. After fast mode was removed for Claude Opus 4.8 on November 30, 2026, staying on the model called for an update whose `model` object leaves out `speed` and repeats each setting that you want to keep. Confirm that you restated those settings.

Second, the update creates a new agent version, and using that version is a separate step. Make the same changes you would make when a model is retired, as described under When a model is retired. Repeat this for each agent that sets `speed: "fast"` on Claude Opus 4.8.